A 78% drop in cost per solved task on one long-horizon coding benchmark, set against a 40% drop on typical workloads, is the evidence Anthropic gave that long-horizon work gains most from cheaper intelligence. Both percentages compare Opus 5.5 with Opus 5, the former being the less expensive model. They were reported on November 13, 2026, in Anthropic's guide to always-on agents, which are agents that run indefinitely and decide how and when to act across many sessions.